# Completing the Todo Items in a Cowork Plugin Customization

The cowork-plugin-customizer skill, found in Anthropic's knowledge-work-plugins repository, guides Claude through tailoring a plugin to one organization's tools and workflows. Phase 3 of its workflow, Complete Todo Items, is where the edits are made.

Two earlier phases supply the material. Phase 0 records any free-form context the user gave, and Phase 1 searches knowledge MCPs, the company-internal chat, document and email connections. When either of these produced a clear answer for an item, the skill tells Claude to apply the change directly, without asking for confirmation. When neither did, Claude is to put the question to the user through the AskUserQuestion tool. The skill specifically warns against assuming that "industry standard" defaults are correct.

AskUserQuestion always carries a Skip button and a free-text input box for custom answers. For that reason the skill instructs Claude not to offer `None` or `Other` among the options.

Four kinds of change are listed for this phase:

1. Placeholder replacements, which belong to generic setup of a template: `~~Jira` becomes `Asana`, and `~~your-org-channel` becomes `#engineering`.
2. Content updates, which modify instructions, skills, workflows or references to match the organization.
3. URL pattern updates, such as `tickets.example.com/your-team/123` becoming `app.asana.com/0/PROJECT_ID/TASK_ID`.
4. Configuration values, such as workspace IDs, project names and team identifiers.

Some questions go unanswered. If the user does not know, or presses Skip, the skill has Claude leave the existing value as it was. In generic setup, that means the `~~`-prefixed placeholder stays in the file.